**Sharing a server log without the token**

Kwame wrote the sign-in server for his media company's APIs. It keeps answering Claude with `{"error":"invalid_grant"}`, and he has run out of things to check.

His server is connected as an authorization server through **Federated agent access** in Claude Tag. Claude sends its token endpoint a form-encoded `POST` with `grant_type=urn:ietf:params:oauth:grant-type:jwt-bearer` and Claude's identity token in `assertion`.

When no troubleshooting entry resolves the problem, Kwame contacts his Anthropic account team and includes the request and response his server logged. He must never send a token itself, so if the logged request shows the `assertion` value, he takes it out first. Anthropic's logs record why a token was refused or not issued, and the time and connection name are enough to find the entry. He also gives the organization name, channel, time zone, and Claude's error text.